**The single-use sign-in link for the first Claude for Government administrator**

A single-use sign-in link is how the first Claude for Government administrator can get in before single sign-on is connected. The administrator opens the sign-in page in a browser, at the agency's Claude for Government address followed by `/gateway`, and that page can send the link by email. The same `/gateway` address is where the Claude for Government admin portal is found.